**Q: When I list spend limit increase requests through the Claude API, the oldest ones come first, like a queue, right?**

No, the order is the reverse. The Claude API's list endpoint returns spend limit increase requests most recent first, so the newest request is at the top of the results. The call is a `GET` on the base path, with no request ID in it:

```
GET /v1/organizations/spend_limit_increase_requests
```

This is the list operation of the Increase Requests resource, which belongs to the organization section of the Claude API reference. The same resource has three more endpoints, each with a request's ID in the path: one retrieves a single request, one approves a pending request and one denies a pending request.